A parent setting up a Cardputer-Adv for a ten-year-old asks what will actually be on it afterward, and whether a folder of homemade programs could go on instead. In the m5-onboard skill of the cwc-makers plugin, the `--apps` option of `onboard.py` decides this. The known name `buddy` resolves to the `buddy/device/` directory in the `moremas/build-with-claude` clone, which holds a custom launcher, Hello, the Claude Buddy BLE client and Snake.

```
python3 scripts/onboard.py --apps buddy
```

The shipped apps, Claude Buddy, Snake and Hello, talk over BLE or USB. Any `--apps` value other than `buddy` is treated as a filesystem path, so the parent can point the option at the folder of homemade programs in place of the shipped bundle.